Report files from a Claude Security scan should be held back from sharing when the credential removal step has not completed. Every password, key and token must be taken out before the files go to anyone else. The sign of this condition is in the findings themselves: a finding's title reads "Not shown: the report can still hold credential values".